A Ruby, PHP, Python or TypeScript codebase that will create agents and sessions in Claude Managed Agents (beta) gets its Anthropic SDK from a single command. Ruby projects run `bundle add anthropic`. PHP projects run `composer require "anthropic-ai/sdk" "guzzlehttp/guzzle:^7"`, which requires the SDK and version 7 of Guzzle together. For Python the command is `pip install anthropic`, and for TypeScript it is `npm install @anthropic-ai/sdk`, with the scoped package name.